**Keeping sessions off the direct API**

Wen administers developer machines at a company that sends all model requests through a cloud provider. He has set sign-in rules, yet he wonders what happens if a tinkerer on the team alters the way the tool launches.

Claude Code checks its sign-in keys, such as `forceLoginOrgUUID`, on the developer's own computer. A developer who changes how Claude Code starts there can run sessions on the Anthropic API under another login, and the Enterprise Admin Console settings won't apply to them.

Because Wen's developers don't need direct access to the Anthropic API, he has a way to limit this: he sets `allowedProviders` in the computer's managed settings and leaves `"anthropic"` out of it. A company whose developers do need direct access to the Anthropic API can't use that approach. For that company, only controls outside Claude Code limit this bypass.